Priya, a development officer at a literacy nonprofit, has uploaded her reading-program statistics to the Claude app. Her notes about next week's board presentation live in a separate document in Google Drive, and she has been copying paragraphs from it into the chat by hand.

For a data visualization task, enabling the Google Drive integration provides Claude with more information in addition to the raw data files. Priya can also click the (+) button in the chat bar to browse files that contain additional information to include. Useful additions are context about the audience and the key questions that the charts should answer. In Claude Academy's "Visualize program data" example, a document called "Board Presentation Context and Audience Notes" accompanies the spreadsheet "Program Data and Metrics 2024", which is the pairing that Priya needs.